**Why Claude Tag's AWS requests shouldn't pass through your own gateway**

Set **Allowed websites** on an **AWS SigV4** custom connector in Claude Tag to the AWS endpoint itself, with no gateway or proxy of yours sitting between Anthropic and AWS. Each request is already signed by Agent Proxy on its way out. If another hop re-signs it, or adds, removes, or reorders its headers, that signature is no longer valid, and AWS answers with `SignatureDoesNotMatch`.